**Adding a note to the conversation without getting a reply**

Chen is building a logistics dashboard where an agent helps dispatchers. When a truck is delayed, the app should add that update to the conversation quietly. Today each update makes the assistant respond, so Chen prefixes them with "do not answer this."

Version 0.2.110 of the Claude Agent SDK for TypeScript added an optional `shouldQuery` field to `SDKUserMessage`, the type for user messages sent to a session. Setting it to `false` appends the message without triggering an assistant turn:

```ts
shouldQuery: false
```

The same release fixed side effects of such messages. They had incorrectly triggered auto-title generation, prompt suggestions and `UserPromptSubmit` hooks. On 0.2.110 or later, Chen can set the field on delay updates and leave it off the dispatchers' real questions.